# Worked example: revising a Claude Tag Bundle

An administrator wants to tidy up a Bundle, the object in the beta Claude Tag API that holds Plugins, repository access, credentials and domains for Claude's sessions.

She begins with `GET /v1/organizations/claude_tag/bundles/{bundle_id}` and finds the Bundle but none of its grants. Those come from four other calls: Get Bundle Plugins, Get Bundle Repositories, List Bundle Credentials (which omits secrets) and List Bundle Domains.

Next she clears the description with Update Bundle.

```
POST /v1/organizations/claude_tag/bundles/{bundle_id}

{"description": null}
```

An empty string would have done the same, and both values also clear `instructions`. Because the update is partial, the name and instructions remain. Had she rewritten the instructions, new sessions would follow them while running sessions kept their original ones.

She then reads the Plugin identifiers with a `GET` on the plugins path and removes them all.

```
POST /v1/organizations/claude_tag/bundles/{bundle_id}/plugins

{"plugin_ids": []}
```

Null would clear the list as well, and a request without `plugin_ids` would alter nothing. To keep some Plugins she would send their identifiers, since the field replaces the entire list. A Plugin already in the Bundle may always be kept, whereas a newly added one must be available to the organization.

Finally she calls Create Bundle Credential, and the request times out. She sends it again and receives 409, which tells her that the credential was stored. The same retry is permitted after a 5xx error, and Create Bundle Domain behaves identically.